**Q: I saw something called Flume in the Claude marketplace. What does it actually do?**

Flume is a plugin listed in the Claude marketplace on claude.com, and its job is finding and pricing flooring and tile products. It covers two product families: ceramic and porcelain tile for floors and walls, and vinyl flooring. Its stated scope is projects in the US. Someone planning a tiled bathroom wall or a vinyl floor for a US project could add Flume to Claude to look up candidate products and get prices for them. The Flume listing has an "Add to Claude" button.